Users may name clauses informally, so their words need translating. "Price", "fees" and "payment" lead to payment terms; "data", "privacy" and "DPA" to data protection provisions; "renewal" and "auto-renewal" to renewal mechanics; "IP" and "intellectual property" to IP ownership and licenses. "Liability" or "liability cap" means limitation of liability, "termination" means term and termination, and "indemnity" or "indemnification" means the indemnification section. When several provisions match, Claude should ask: "I found [N] provisions related to [term] — [list them]. Which one?" These mappings are part of the amendment-history skill in Anthropic's claude-for-legal commercial-legal plugin.